Sending the question first and listening second, a sailing-school weather-briefing script in Python sometimes shows no live text at all, only the finished answer.

In Claude Managed Agents (beta, header `managed-agents-2026-04-01`), a connection opened after a model request started receives no preview deltas for that in-flight event. Open the session stream with `event_deltas` first, then send inside the context manager:

```python
with client.beta.sessions.events.stream(
    session.id, event_deltas=["agent.message"]
) as stream:
    client.beta.sessions.events.send(
        session.id,
        events=[{"type": "user.message",
                 "content": [{"type": "text", "text": "Explain today's tide table."}]}],
    )
    for event in stream:
        match event.type:
            case "event_start":
                ...  # begin preview
            case "event_delta":
                ...  # extend preview
            case "agent.message":
                ...  # replace preview
            case "span.model_request_end":
                ...  # close leftovers
            case "session.status_idle":
                break
```

The `match` covers five event types. `agent.message` is the buffered, authoritative record, `span.model_request_end` closes any preview whose buffered event never came, and `session.status_idle` ends the loop.